A city bike-share operator runs a Java service that answers rider questions with Claude. Its build produces a dependency report from a hand-kept mapping file with one license line per artifact. Facing the upgrade from v2 of the Claude API Java SDK, the engineer expects to research each Anthropic artifact separately.

One rule is enough. With the Java SDK release that first uses API version `2026-10-21`, the license moves from the MIT License to the Apache License, Version 2.0, and the change covers every `com.anthropic` artifact. The engineer can mark all upgraded entries in that group as Apache 2.0 at once.

Earlier versions remain under the MIT License, so any service that has not yet upgraded keeps its existing lines. The Java source needs no edits on account of the license.